**The console on our self-hosted Claude Managed Agents server tells me logging in isn't set up on this server. Did I do something wrong?**

That message means console sign-in hasn't been configured, and an administrator needs to set it up. It's a one-time job with three steps: setting up single sign-on including the terminal login, serving the console over HTTPS, and adding the console's address to the terminal-login application in your identity provider.

A server API key won't get you past the message, since the console doesn't accept that key. After the administrator finishes, open the console again and click **Continue with SSO**.